Handing developers MCP servers and restricting their MCP servers are separate tasks in Claude Code managed settings. To supply remote servers to everyone next to the ones they add themselves, with no restriction involved, use `managedMcpServers` on Claude Code v2.1.259 or later. To make the organization's `allowedMcpServers` list the only one that counts, set `allowManagedMcpServersOnly` to `true`. Claude Code reads both keys only from a managed source.